Internal dashboards, legacy systems, and vendor portals are examples of tools that don't connect directly to Claude, unlike many of the tools people use every day. Claude can still work in such apps by going through the browser, where it sees the page and takes actions in it. The Anthropic extension that makes this possible is Claude in Chrome.